D&B Finance Analytics supports portfolio monitoring and risk prioritization when used with Claude. Its Claude marketplace listing gives one example prompt for monitoring portfolio health: "Which customers in my portfolio show elevated risk or signs of deterioration?" A second example helps prioritize risk management activities: "Which customers should I review first based on recent alerts, exposure, and risk changes?" A D&B Finance Analytics license is needed for either use.